**Where's the setting that stops Claude from changing models on me when a message gets flagged?**

The feature is called automatic model switching, and it's on by default once you first select Claude Opus 5.6, Opus 5.5, or Opus 5. You can disable it whenever you want:

1. In Claude, open **Settings > Capabilities**. In Claude Code, open **Config > MODEL & OUTPUT**.
2. Turn off the toggle named **Switch models when a message is flagged**.

Once it's off, a request that would have fallen back to a less capable model pauses the conversation instead, and you decide whether to edit the message or send it to another model yourself.